**What's a common mistake when moving to `client.messages.stream()`?**

*Experienced with event streams elsewhere, first time on the Claude API Python SDK. My plan: append deltas to a buffer, concatenate the tool JSON, pull usage off the events. Any trap there?*

That plan is the trap. The `messages.stream()` helper already assembles the text, the tool inputs and the usage into one message, so don't collect them from events yourself. Use events for live display only, and take the result from `get_final_message()`.

```python
with client.messages.stream(
    model="claude-opus-5-6",
    max_tokens=64000,
    messages=[{"role": "user", "content": "Hello"}]
) as stream:
    for text in stream.text_stream:
        print(text, end="", flush=True)  # display only
    response = stream.get_final_message()

tool_uses = [b for b in response.content if b.type == "tool_use"]
print(response.usage.output_tokens)
```

Only the raw form, `messages.create(..., stream=True)`, leaves accumulation to you.